In the Console, the deployment form for Claude Managed Agents (beta) has a gap: memory stores are not offered for self-hosted environments. This is a limit of the form and not of the platform. A scheduled deployment that targets a self-hosted environment can attach `memory_store` resources (an SDK worker is required), and the attachment is done through the API or the SDK instead.